**Q: My Python audit script follows each setting's source and fetches that workspace. It crashes on channels shared Grid-wide. Permissions problem?**

More likely it's how Grid settings are reported. In the Claude Tag API (beta, Claude Enterprise organizations only), a channel stored under a Slack Enterprise Grid's ID inherits any settings that an owner stored on the Grid itself. The setting's source names them as a `slack_workspace`, yet Get Slack Workspace returns `404` for that source's ID. This call, which works for a workspace's `slws_` ID, fails when given it:

```python
client = anthropic.Anthropic()

workspace = client.beta.organization.claude_tag.slack_workspaces.retrieve(
    "slws_011CZkZnWa7xPc3uJfZe5LgT"
)
```

Have the script handle that `404` and note that those Grid-level settings are found in claude.ai.